Nikhil works the help desk and used to spot Claude Code's background helpers in Activity Monitor by their names. Since the company began routing Claude Code through its sandbox script, those names have vanished, and he worries that something is hiding the processes.

Nothing is being concealed. When a corporate launcher is configured, for example with `CLAUDE_CODE_PROCESS_WRAPPER` (Claude Code v2.1.208 or later), `ps` and Activity Monitor no longer show the `claude bg-pty-host` and `claude bg-spare` labels for the background helper processes. The launcher ends with `exec`, which rebuilds the argument list, and the labels are lost as a side effect.

The processes are otherwise unchanged. Claude Code doesn't depend on the labels either, because it identifies its own processes by binary path and never by display name. Nikhil can close the ticket and stop searching process monitors for those two labels.